**Q: I was planning to key each participant's data on the user ID from `getUserContext`. That ID comes back for external guests too, doesn't it?**

No, it doesn't. External guests with no Zoom account are in the Zoom Apps SDK's Unauthenticated state, and the Guest Mode example in the Zoom plugin (in Anthropic's knowledge-work-plugins repository) says `getUserContext` returns only minimal data for them, with no user ID. `getUserContext` is the SDK call that tells a Zoom App about the current participant. API use in the Unauthenticated state is also very limited. A design keyed on user ID therefore has nothing to key on for these guests, and the example gives them a guest view with read-only or minimal content and an authorize button.